**Four wrong assumptions about what a PDF costs on the Claude API**

*"PDFs are billed at a special document rate."* They are not. A PDF sent to Claude through the Messages API is charged at standard API pricing, with no separate PDF fee. The bill follows the token count, and two things drive that count: how much text is extracted from the file and how many pages it has.

*"Only the words count."* Each page contributes twice. The system converts the page into an image, extracts the page's text, and gives Claude the two together. The image is the reason you can ask about a chart, a diagram or other non-textual content, and it consumes visual tokens on top of the text tokens.

*"A more capable model spends more tokens on each page image."* The ceiling is identical on every Claude model: at most 1,568 visual tokens per page. The API fits page images within the limits of the Standard resolution tier, so choosing a different model does not raise that maximum.

*"Every page costs about the same."* The text portion varies with content density and typically falls between 1,500 and 3,000 tokens per page. A 10-page brochure would therefore be estimated at 15,000 to 30,000 text tokens, plus no more than 15,680 visual tokens. Those text figures are typical values, not limits, so a particular file can fall outside them.

When the estimate has to be specific to one document, use token counting to estimate the cost of that file.